`client.beta.sessions.create` starts a Claude Managed Agents (beta) session in the Python SDK, and its `environment_id` argument selects the environment, meaning the sandbox configuration the session runs in. The value is the environment's ID as a string.

```python
session = client.beta.sessions.create(
    agent=agent.id,
    environment_id=environment.id,
)
```

Here `agent` and `environment` are objects created earlier, and the call passes the `id` of each.